Suppose a rolled-back self-hosted Claude Managed Agents server returns an error that asks you to delete a credential used for workload authorization grants (beta). Leave it alone, and leave its vault too, if it's one you recorded in advance. That recording is the preparation step: before the rollback begins, you save what the API holds for every active `wag` credential.